Several `AssistantMessage` objects from one turn in the Python Agent SDK can show an identical ID, because the API message ID is shared among them. That shared value is `message_id`, so it does not single out one message. An app that needs an identifier unique within the session transcript should use the other optional field, `uuid`.

```python
by_uuid = {}
if isinstance(message, AssistantMessage) and message.uuid is not None:
    by_uuid[message.uuid] = message
```